`safeguards_storage` and `transcripts_storage` are the workspace storage fields that can name a customer-owned bucket in Enterprise Frontier Safeguards (EFS, in beta). To detach the bucket through the Admin API, set each field that names it to type `internal`. You can set one field or both in a single request. Once both are on `internal`, the bucket receives no more Transcripts or Safety Case files from that workspace.